**`tool_use` blocks spread over several responses**

`tool_use` blocks, which hold Claude's calls to client tools, can appear in any response of a turn that uses Resumable Messages, a Claude API beta enabled with the `resumption-2026-10-08` header. When the turn ends with a `stop_reason` of `tool_use`, the application runs the calls from every response of that turn, apart from skipped calls. The last response might hold no `tool_use` block at all, so it can't serve as the only place to look.